# Reading a Voyage AI binary embedding backwards

Quantization replaces the high-precision numbers in an embedding (a vector representing text) with lower-precision ones. Voyage AI, an embeddings provider that Claude developers can use, selects the format through `output_dtype`, and the available types depend on the model. This exercise starts from a returned integer and recovers what it encodes.

First establish which type was requested. With `int8` the response holds 1-byte integers from -128 to 127, and with `uint8` from 0 to 255. The types `binary` and `ubinary` also deliver 8-bit integers, as `int8` and `uint8` respectively, but each of those is a container for eight single-bit values.

Suppose a `binary` response contains -51. That type uses the offset binary method, in which the stored number is the unsigned value minus 128. Adding 128 gives 77, the number that `ubinary` would report directly. Written in eight bits, with the most significant bit on the left, 77 is 01001101.

```python
def bits_from_binary(n):
    return format(n + 128, "08b")

def bits_from_ubinary(n):
    return format(n, "08b")

print(bits_from_binary(-51))   # 01001101
print(bits_from_ubinary(77))   # 01001101
print(bits_from_binary(25))    # 10011001
```

The sequence 0, 1, 0, 0, 1, 1, 0, 1 says that the second, fifth, sixth and eighth original values were positive. A zero bit has two possible origins, because both negative values and exact zeros quantize to 0.

Unpacking also restores the dimension count. A `binary` or `ubinary` list is 1/8 as long as the embedding, so 32 integers expand to 256 bits, one for each dimension of a 256-dimension vector.